The developers of a language-learning app were told by their lead to stop searching old Claude conversations on their phones. She had learned that typed search words could land in logs not covered by the encryption key the company added to Claude Enterprise, and a ban seemed the simplest response.

An app update handles chat search. In a Claude Enterprise organization with customer-managed encryption keys (CMEK), these versions keep chat search terms out of the request URL:

| App | Update to |
| --- | --- |
| Claude for iOS | 1.260916 or later |
| Claude for Android | 1.261123 or later |

Earlier versions send those terms in the URL. The update concerns chat search only. Search boxes that find projects, artifacts, or members by name, including the search panel in the mobile apps' side menu, send typed terms in the request URL, so those terms might still be logged outside the company's key.